**Q: Some of our operations get worked out from part geometry and aren't on a routing. How does the Claude for Manufacturing quote-build date check know which work centre to load them onto?**

The date check in the quote-build skill has two ways to assign an operation to a work centre. The first is the routing, which supplies the work centre directly. For a geometry-derived operation, the skill instead uses the machine class to work centre map held in the Plant context, which links a class of machine to a work centre in the plant. Once each operation has a work centre, its setup and run hours are compared with what is already loaded there between now and the requested delivery date.